# How to undo a PR Steward push and take over the pull request

PR Steward, the Claude Code agent that works on GitHub pull requests you open in repositories where it's on, pushes fixes directly to your branch. Follow these steps when you don't want one of those fixes.

1. **Find the right comment.** PR Steward opens with a comment headed **Claude PR Steward** when it first starts, and then posts a progress comment on each side of a piece of work. The one you need comes after the push. It states what changed and how to reverse it. Claude writes these comments, so expect the phrasing to vary. One might read:

   ```text
   Pushed a1b2c3d: parse_date now accepts a date with no time zone, which is the case that test_parse_date covers. To undo it, revert a1b2c3d, or remove the claude-pr-steward-watching label to stop me entirely.

   – Claude PR steward · Settings
   ```

2. **Use the commit list if comments are muted.** When you have muted PR Steward's comments, search the pull request's commit list for the fix instead. Its commits show `Claude <noreply@anthropic.com>` as author and also as committer.

3. **Revert the commits.** They are ordinary commits on your branch. For the comment above, the commit to revert is `a1b2c3d`.

4. **Stop PR Steward if you want to continue alone.** Either remove the `claude-pr-steward-watching` label from the pull request or post this comment:

   ```text
   @claude stop
   ```

   Both actions stop it on that one pull request.